The staff of an interior-design studio share a claude.ai organization, and their web developer has been searching its settings for a place to register the studio's client portal so homeowners can log in with Claude accounts. He is looking in the wrong kind of organization. The OAuth app for signing in with Claude, a beta feature, is created in a Claude Console organization, not in a claude.ai organization. That Console organization must be on the first-party Claude API (`api.anthropic.com`), and whoever creates the app needs the Admin role in it. If the studio reaches Claude models only through a cloud platform, it has to create a separate organization on the Claude API for the app. With Admin access in the right organization, the developer starts from the Console's OAuth apps page.